`/v1/user_profiles` is the path of Claude's user profile endpoints, which Microsoft Foundry does not provide under either hosting option. Create the profiles on the Claude API instead. Signing in with Claude is likewise unsupported through Foundry, and its alternative is to create your app in an organization on the first-party Claude API.